When building the headers for a request that permanently deletes a Claude chat, two named headers apply, and only one of them is optional. The optional one is the string header `x-api-key`. The string header `anthropic-version` carries no optional marking. Both are listed for the Claude API's Delete chat compliance endpoint, reached at `DELETE /v1/compliance/apps/chats/{claude_chat_id}`.